**Q: How do I show Anthropic that I own the domain for my Sign in with Claude app? File upload, meta tag, email?**

It's a DNS TXT record. The **Prove your domain** step in the Claude Console gives you the record. Add it wherever you manage the domain's DNS, click **Check**, and once the domain reads **Proven**, click **Continue**.

Timing is the part that catches people, because a DNS change can take up to 48 hours to take effect. You don't have to wait for the submission dialog box to see the record: the checklist on the OAuth app's page has its own **Prove your domain** step, where you can set the homepage and get the record early. Sign in with Claude is a beta service, and these steps may change.